**Telling from the stream that Claude invoked a skill**

A developer who sends "Check this project for security issues" through the Claude Agent SDK may want to confirm that Claude picked the `security-check` skill, a vulnerability scan defined in a `SKILL.md` file. Printing each message from `query()` shows the sequence. The work itself is visible as `Read` calls on the project files, made while the skill runs. Ahead of those calls, the stream records the invocation itself as a use of the Skill tool.